**`allowedEgressHosts` and the sites a drawing can load from**

`allowedEgressHosts`, the agent egress allowlist of Claude Desktop on third-party (3P), generally decides which public sites Claude's drawings (charts, diagrams, and question forms) can reach. In version 20.3155.0 or later, a drawing can load code libraries, map data, and fonts from six sites: `cdnjs.cloudflare.com`, `cdn.jsdelivr.net`, `unpkg.com`, `esm.sh`, `fonts.googleapis.com`, and `fonts.gstatic.com`. Each needs an entry that isn't an object, for example `"*"`, and the perimeter firewall must allow it too. Different rules apply when there is no list or `disableNonessentialServices` is `true`. Before 20.3155.0, a drawing's frame has no network access.